**Knowing when a skill listing in the Claude API is finished**

A client paging through `GET /v1/skills` (List Skills) in the Claude API has reached the end once the response's token is `null`; a string value means another page can be requested by sending it as the `page` parameter. That token lives in the field `next_page`. The skills themselves, an array of Skill objects, are in the response's only other field, `data`.

```json
{
  "data": [],
  "next_page": null
}
```